**Textbook passage: the user message that stays open**

Async tools on the Claude Messages API let an application answer a slow tool call at once with a `tool_result` whose `status` is `"running"`, and deliver another `tool_result` for the same call later (a late result). The feature needs no beta header of its own. Usually each request adds a new `user` message after Claude's latest response.

That rhythm breaks when an application declines to keep a response. Two common reasons are an empty response and one that `max_tokens` ended halfway through a tool call. Without that response in `messages`, the last `user` message the application sent is still the final entry, and fresh results go into it.

One constraint governs the edit: a message has room for a single result per call. The application therefore looks at what the message already says about the call. There may be nothing, there may be the first running result, or there may be a progress update, meaning a late result reporting that the work is still running.

The empty case is the simplest. Whether the new result is running or final, the application adds it.

A progress update needs more care, because its output exists nowhere else in the conversation. Overwriting it would discard that output. The application instead replaces it with one block that holds the old output and the new, under the new result's `status`:

```json
{
  "type": "tool_result",
  "tool_use_id": "toolu_07",
  "status": "running",
  "content": "Encode 31: 3 of 8 clips done so far.\nEncode 31: 6 of 8 clips done so far."
}
```

The words "so far" can remain even when the new result is final, since the API tells Claude the `status` of a late result. A first running result is handled differently: a final result replaces it outright. All other blocks in the message stay untouched.